`/ship` and `/steward` are Claude Code commands: the first opens a pull request or merge request, and the second starts Claude following up on one that's already open. Both treat a checkout as a GitHub checkout whenever it has a remote on github.com. On a GitLab, Bitbucket, or Azure DevOps repository, a message that mentions `gh` or GitHub is the cue to list your remotes:

```bash
git remote -v
```

If a github.com remote appears and you don't need it, remove it, for example one named `upstream`:

```bash
git remote remove upstream
```